Migration to Claude Fable 5.2 includes a review of whatever was built for an earlier model. Claude Fable 5.2 behaves differently from its predecessors in several ways, so a system prompt, skills, or harness designed for Claude Fable 5.1 or Claude Opus 5.5 needs another look. The effort setting, which governs thinking, tool calls, turn time, and token use, needs the same attention. Don't reuse the level you tuned on either of those models. Run the effort sweep again, testing levels against your own evals on Claude Fable 5.2.